**The `spend_limit_increase_request` response object**

`spend_limit_increase_request` is the `type` of the object that the Claude API's Approve Spend Limit Increase Request endpoint returns with HTTP 200. After a successful approval its `status` is `"approved"`. The remaining fields are `id`, `actor` (who submitted the request), `created_at`, `period`, `resolution` (how it was resolved), `resolved_at`, `resolved_by` (who approved or denied it), `spend_limit` (the configured cap) and `spend_summary` (the member's effective-limit report row).